To archive or delete the chat, project, task, or coding session you currently have open in Claude Desktop, press `⌘K` (on Windows and Linux, `Ctrl+K`) and choose the action there. This route was added on 2026-07-07 in v1.19367.0, and the shortcut opens the command palette.